**`callsProtectedTool(body)`**

`callsProtectedTool` is the TypeScript helper in the example lazy-authentication MCP server for Claude connectors that decides whether a request needs sign-in. It accepts a JSON-RPC body that is either one message or an array, and returns true if any message is a `tools/call` whose `params.name` is a string in the `PROTECTED_TOOLS` set.

```ts
function callsProtectedTool(body: unknown): boolean {
  const messages = Array.isArray(body) ? body : [body];
  for (const msg of messages) {
    if (
      msg &&
      typeof msg === "object" &&
      (msg as { method?: unknown }).method === "tools/call"
    ) {
      const name = (msg as { params?: { name?: unknown } }).params?.name;
      if (typeof name === "string" && PROTECTED_TOOLS.has(name)) {
        return true;
      }
    }
  }
  return false;
}
```